`issuer_id`, `match` and `target` each behave in a specific way in the Claude API's beta Update Federation Rule endpoint. The `issuer_id` of a federation rule is immutable. `match` and `target`, when set in the request, replace the stored objects whole. For `match`, every populated matcher field must pass. For `target`, the type is currently always `service_account`.

```json
{
  "target": {
    "type": "service_account",
    "service_account_id": "svac_01SDCCSbTxrXDpWc1phhtcfK"
  }
}
```